Subtotal: For Brands, the Claude marketplace plugin for brands that use Subtotal's shared purchase data, includes four tools whose names start with `create_`: `create_flow`, `create_link_token`, `create_product_group` and `create_webhook`. Three begin with `delete_`: `delete_product_group`, `delete_simulated_connection` and `delete_webhook`. The tool list also contains `disconnect_connection` and `invite_team_member`. The plugin lets users manage product groups, Link tokens, webhooks, flows and team invites.